Some Claude API applications respond quickly while busy but make the first user after an idle period wait longer. That pattern calls for having the prompt cache ready when traffic resumes, and three options serve it: pre-warming, a longer cache duration and keep-alives. None of them is free, as all three are billed. Skip them when requests arrive steadily or when the prompt prefix is short, because neither kind of workload benefits.